**Q: Some of my Claude API requests are simple. How do I switch thinking on only for the hard ones when I call Claude Fable 5.2?**

Thinking isn't something you toggle on this model. Adaptive thinking is always on for Claude Fable 5.2, and the same goes for Claude Mythos 5.2, so simple and hard requests alike run with it.

The control you do have is depth. Use the effort parameter to set how deeply Claude Fable 5.2 or Claude Mythos 5.2 thinks. If your code was planned around an on/off choice for easy versus difficult tasks, make that choice through effort instead.